One hour is the default upper limit on a Claude API access token issued through Workload Identity Federation, the exchange of an identity provider (IdP) JWT for an Anthropic token. A workload may receive less than that if the JWT it presents is nearly expired, though never less than 60 seconds. The 3,600-second default belongs to a field on the federation rule that matched the JWT: `token_lifetime_seconds`.